**Why outsiders can hold valid tokens for your server**

Someone with no connection to your organization can get a valid token from Google or GitHub Actions, because those providers serve every customer from the same issuer address. On a self-hosted Claude Managed Agents server that uses such a provider for sign-in, only the `roles` entries block that person. A successful start after upgrading from 0.17.0 or earlier doesn't prove that those entries are safe, since the startup check catches only some unsafe ones. If your provider has a single `issuer_url` for all customers, update its issuer entry to meet the rules for shared providers.